A token printed by `gcloud auth application-default print-access-token` is what authenticates a dream listing on Google Cloud (Anthropic managed); it is sent as `Authorization: Bearer $(gcloud auth application-default print-access-token)`. The example request also includes `anthropic-version: 2026-10-21` and `anthropic-beta: dreaming-2026-04-21`. The project and workspace are named in the URL, `https://claude.googleapis.com/v1/projects/$ANTHROPIC_GOOGLE_CLOUD_PROJECT/locations/global/workspaces/$ANTHROPIC_GOOGLE_CLOUD_WORKSPACE_ID/invoke/v1/dreams`, which is the address of Claude's beta List Dreams endpoint on that platform.